A timestamped record of which actions an approval gate allowed and which it blocked is available in Claude Code, where such gates are hook scripts that run before Claude acts. The record may be incomplete on older builds, which write nothing when a hook from managed settings refuses a direct tool call. Getting these allow and block decisions logged depends on first exporting OpenTelemetry events.